Eric Pace, Head of AI at Cox Communications, and Mark Greatrex, the company's president, described their own use of Claude in Anthropic's June 25, 2026 Q&A. Pace said he uses Claude Code for pretty much everything and had started using Cowork, which lets Claude access local files and complete tasks autonomously, for long-running research tasks. He had also built a personal-brand engine in Cowork. Greatrex said he uses Claude all the time as a thought partner that makes him more creative and more productive.